Keeping a record of prompts and completions doesn't mean exposing them on Claude Models on Google Cloud (Google managed). Data sharing for Claude Opus 5.6 lets Anthropic access that model's prompts and responses, but logging is a different setting, and neither Anthropic nor Google gains access to your content when you switch it on. Such logs are useful for understanding your activity and for examining possible misuse, and Anthropic advises holding at least the last 30 days. The tool that produces them is Agent Platform's request-response logging service.